**Editing repository files during a Claude Code session**

Editing a source file that Claude already read does not disturb the prompt cache in Claude Code. The cached prefix, meaning the start of the request that the API matches against recently processed content, stays intact. The copy of the file that entered the conversation when Claude read it is not changed by your edit, so the request's earlier content still matches.